**Telling an operator that compaction worked without revealing its text (C#)**

A console tool built on the Claude API's beta compaction feature may want to report success or failure after each turn. The text that compaction produces can contain secrets, which rules out echoing it to the screen or a log file. Failure, however, leaves that text null, so a null check gives the answer safely. In the Anthropic C# SDK the expression is `compaction.Content is not null`, evaluated on the `BetaCompactionBlock` from `TryPickCompaction`.

```csharp
foreach (BetaContentBlock block in resp.Content)
{
    if (block.TryPickCompaction(out BetaCompactionBlock? compaction))
        Console.WriteLine($"compacted: {compaction.Content is not null}");
}
```